**Comparing two tool groups in the Tabs MCP connector: billing documents and business records**

The Tabs MCP connector gives AI assistants such as Claude a way to query billing, revenue and contract data over the Model Context Protocol (MCP). It is listed in the Claude marketplace on claude.com, and Tabs describes itself there with the line "Make complex revenue simple at scale." Setting aside its contract tools, the connector's remaining tools fall into two groups.

**Billing documents (seven tools).** These cover invoices, payments and credit memos.

- Invoices: `invoices_get`, `invoices_list`
- Payments: `payments_get`, `payments_list`
- Credit memos: `credit_memos_get`, `credit_memos_list`, `credit_memos_by_invoice`

**Parties and catalog (nine tools).** These cover customers, merchants, products and items.

- Customers: `customers_get`, `customers_list`, `customers_contacts_list`
- Merchants: `list_merchants`, `merchants_info_get`
- Products: `products_get`, `products_list`
- Items: `items_get`, `items_list`

The two groups share a naming habit. Most record types have one tool ending in `_get` and one ending in `_list`; invoices, payments, products and items have exactly that pair and nothing more.

The differences lie in the extras and exceptions. Credit memos add a third tool, `credit_memos_by_invoice`, whose name ties memos to an invoice. Customers add `customers_contacts_list` for contacts. Merchants break the pattern twice: the listing tool puts the verb first as `list_merchants`, and the get tool is `merchants_info_get` rather than following the shorter form used elsewhere in the Tabs connector.